One hard question arrives late in a long, cached Claude API conversation, and the developer wants a different effort for it. Flipping the request's top-level effort value risks a prompt cache restart, which would make the API reprocess the prefix that earlier calls had cached. The change can be made in an append-only way that leaves the top-level configuration steady. That form is called per-message effort.